A recipe-app studio resells Claude-powered features, and one customer who hosts its own Amazon S3 bucket wonders whether any Anthropic caller allowed to write transcripts could simply declare itself a deleter. The Terraform setup file for Enterprise Frontier Safeguards (EFS) on Claude Platform addresses this in the trust policy of the transcripts and review roles. Version deletion across transcripts, and of review files, is tied to a removal source identity, the purpose label a caller sets when assuming the role. A Deny statement guards that label:

```hcl
{
  Sid       = "OnlyNamedRolesMayRemove"
  Effect    = "Deny"
  Principal = { AWS = "*" }
  Action    = "sts:AssumeRole"
  Condition = {
    ArnNotEquals = {
      "aws:PrincipalArn" = each.value.removal_callers
    }
    StringEquals = {
      "sts:SourceIdentity" = each.value.removal_identity
    }
  }
},
```

Any principal whose ARN is missing from the role's named removal callers is refused `sts:AssumeRole` with the removal identity.